The floor schematic of Claude for Manufacturing's `daily-production-report` skill is approximate by design. Machines are drawn as boxes, whatever their real shape. A zone that is not a rectangle is drawn from its outline points when the saved layout holds them, and as its bounding box when the layout does not. The schematic carries one line stating that positions are schematic, not to scale.